**Troubleshooting: common frustrations of scientists using AI, and where the course addresses them**

These entries map problems to parts of AI Fluency for Scientists (beta), a Claude Academy course.

**"The answers are generic."** AIs tend to give generic answers when they lack context about your work. The section *Give AI the context and goals it needs* shows how to make your research context persist between sessions, and it includes five experiments to try. One of the things you build in the course is a workspace where Claude already knows your research.

**"I haven't decided what data to give it."** *Lay the groundwork* has you plan your collaboration and set rules for sharing before you hand over any work. The course also teaches how to get help analyzing sensitive data without sharing the data.

**"I can't verify what it told me."** You learn to ask for checkable answers that show the code, assumptions and sources. *Build good habits for working with AI* adds seven habits that hold for any AI tool.

**"It only saves time while I'm sitting there."** That is how chat works, since you direct every step. *Learn to work agentically* covers handing off a whole workflow and testing whether the result can be trusted. You finish it with a tested skill that does part of your work and an agent that finds new papers and reports on your field every week.

**"I can't tell whether a new model helps me."** The course has you build a five-task benchmark, a fixed test showing whether a new model is better at your work.